`EnableLogging` is the policy setting that makes the Office Telemetry Log record events on Windows. Data collection is disabled in Office by default, so an administrator investigating a Claude for M365 problem has to turn the setting on first. The log can then list add-in CPU and runtime error events. After enabling the policy, open this folder:

```text
%localappdata%\Microsoft\Office\16.0\Telemetry
```